**Why the earlier Claude CLI binary stays installed**

Conversations in Claude Desktop on third-party (3P) keep running on the earlier version of the Claude CLI binary, the app's helper program, until the current version downloads successfully, so an administrator should not remove it. This matters on versions before 4.23118.0 when a user has sent a message to start the download and the import wizard still says "Importing a claude.ai export needs a newer version of this app". The administrator's next step is the troubleshooting named "Workspace or Claude CLI fails to download".